Museum audio-guide developers had watched a demo pretend to deploy a branch while an agent drafted a release note. Now they wanted it to drive their real staging servers.

The demo is the Python tutorial client for async tools in Claude Managed Agents (beta, header `managed-agents-2026-04-01`), which runs a custom tool in a background thread and messages the agent meanwhile. Moving it into an application takes two pieces of work. First, replace the placeholder, which only sleeps and returns text, with real deployment code:

```python
def run_deploy(tool_input: dict[str, object]) -> str:
    time.sleep(2)
    if "branch" not in tool_input:
        raise ValueError("branch is required")
    return "Deployed to staging."
```

Second, handle failures. The client already sends an error result when `run_deploy` raises an exception, but cases such as an event stream that ends early need code of your own. It also ignores permission outcomes, so it suits only tools on `always_allow`.